A classified ads summarizer for boat buyers is moving from demo to paid service. Sellers write the listings, including any addresses in them, and the only safeguard so far is a function that vets where the agent navigates.

That function is the URL policy of the browser toolset in the Claude Python and TypeScript SDKs (beta). You write it, and making it production ready is your responsibility. It has to assume that an attacker can choose any hostname or URL coming from page content.

The policy also has blind spots. Links Claude clicks, forms it submits, redirects and a page's own requests are seen only by the driver, your browser-control code, so intercept requests there and apply the same rules. Add egress rules on the container for what no URL check can see. Browser-style URL parsing and scheme refusal also belong in the production version.